**Moving the day Claude charges a subscription**

Kwame, a night-shift nurse studying for a certification, is charged for Claude Pro two days before payday and would like the payment to fall after it. He purchased the plan on the web.

There is no direct way to change the billing date of a web-purchased Claude Pro, Max, or Ultra subscription. A workaround exists: unsubscribe from the current plan, then resubscribe on the preferred date. Resubscribing establishes a new monthly billing cycle on that date, so Kwame would sign up again on the day he wants to be charged.

One caution applies before the plan ends. If he has unused limit resets, he should use them first, because Anthropic cannot guarantee that they will be available when he resubscribes.